A beekeeping-supply shop has an order-email drafter with one model name hard-coded in six files. The freelancer who built it on Claude Platform on AWS, the Anthropic-operated Claude API accessed through an AWS account, is writing a handover note and is tempted to say that the tool needs no upkeep.

That promise would be wrong. Anthropic regularly retires older Claude models as safer and more capable ones launch, so an integration should not assume its chosen model stays available forever. Anthropic publishes all API deprecations along with recommended replacements, on its Model deprecations page at `https://platform.claude.com/docs/en/about-claude/model-deprecations`.

Her note therefore tells the shop's next developer to check that list for the model in use and, if it appears there, to move to the recommended replacement. She also gathers the six hard-coded names into one setting so that the change takes a single edit.